`agent.tool_use`, `agent.mcp_tool_use`, and `agent.custom_tool_use` are the events for individual tool calls in Claude Managed Agents (beta). On the primary stream (the session-level event stream), a subagent's events of these types can arrive later than the `session.thread_status_idle` event whose `stop_reason.event_ids` refers to them. If your client posts a `user.tool_confirmation` during that gap, for a call whose event hasn't arrived, the request can return a 400 error.